`allowed_inference_geos` is the workspace setting that limits which geographies a Claude Managed Agents (beta) `inference_geo` pin may name, and existing pins are not grandfathered when it changes. If a workspace admin narrows it so that an agent's pinned geo is no longer permitted, new sessions from that agent are rejected. A session that was already running refuses its next turn. Workspaces rely on this strictness for residency, so enforcement holds even against a policy change made mid-session.